A consultant looks after monitoring for three clients. One calls Claude directly, one reaches it through AWS and one through Google Cloud, and all three want the place that receives their trace data renamed. She wonders whether that means learning three different operations.

One operation covers them all: Update a Telemetry Destination, part of the beta Claude API, `POST /v1/organizations/telemetry_destinations/{destination_id}`. A telemetry destination is an organization's OTLP/HTTP endpoint for exported OpenTelemetry spans. The base URL and the authentication differ by platform:

- Direct Claude API: `https://api.anthropic.com`, with `Authorization: Bearer $ANTHROPIC_API_KEY`.
- Claude Platform on AWS: `https://aws-external-anthropic.$AWS_REGION.api.aws`, signed with AWS SigV4.
- Google Cloud (Anthropic managed): `https://claude.googleapis.com/v1/projects/$ANTHROPIC_GOOGLE_CLOUD_PROJECT/locations/global/claudeOrganization/invoke`, with a Bearer access token from `gcloud auth application-default print-access-token`.

For the rename she sends `display_name` (1 to 255 characters) in the JSON body. Every update must carry at least one field.